**Request hooks in the self-hosted Agent Proxy**

A request hook lets the self-hosted Agent Proxy for Claude Code keep a whole request from being sent to Anthropic. It runs for hosts other than `api.anthropic.com`. When the hook blocks a request or answers it itself, the proxy doesn't send that request to Anthropic. Two paths remain open. What the hook returns can appear in the session's transcript, which reaches Anthropic. And what Claude writes in the session, such as the command that made the request, still reaches Anthropic as well.